To make a Claude Code effort choice (how hard the model works) hold for this session and later ones through configuration, there are two places to put it. A settings file entry takes one of four values, `low`, `medium`, `high` or `xhigh`, under the key `effortLevel`. The environment route takes a level name or `auto`, and the variable is named `CLAUDE_CODE_EFFORT_LEVEL`:

```bash
export CLAUDE_CODE_EFFORT_LEVEL=medium
```